**Saved spend caps persist across Linked billing status changes**

A saved spend cap, the monthly limit a customer puts on a Linked billing app (Claude Platform OAuth, beta), survives the app's status changes in both directions. When a live app's change is in review or not approved, each linked organization holds on to its setting, whether that is more than $50 USD or no cap at all. When an app moves from testing to live, caps saved during testing remain as they were, and customers gain the ability to raise or remove them.